An accounts clerk keeps the month's invoices on the office's shared Z: drive, which her Windows PC connects to over the network. Whenever she asked Claude to sort them, she had to click through a folder picker to find the location herself, so she taped the path to her monitor.

Claude Desktop v19.39161.4 (2026-12-18) removed that step for tasks that run on the user's own computer on Windows. After the change, when a person asked Claude to use a folder on a mapped network drive, Claude asked them to allow that folder instead of making them choose it in a picker. The clerk can name the invoice folder in her request and approve the question. The permission is requested once per task, so a new task that uses the same folder asks again.